`max_tokens` has a recommended value of 64,000 for agentic work on the Claude API, which is also the published starting point at `xhigh` or `max` effort:

```json
"max_tokens": 64000
```

Where a single cut-off attempt is costly, the value can go up to the model's maximum output. Responses this large should be streamed. Before setting it, check the target model's section of the Effort parameter documentation, because a `max_tokens` value recommended there replaces the 64,000.